Enterprise Data Controls serves workspaces that qualify for Enterprise Frontier Safeguards (EFS, in beta) but keep using storage run by Anthropic. Such a workspace can use a customer-managed key (CMEK). On Claude Platform, meaning the Claude API set up in the Claude Console, it can also turn off Anthropic Human Review, the review of monitoring findings by a small Anthropic team. Anthropic continues to store the Sealed Safety Data (encrypted prompts, responses, and model reasoning), so the setup is not EFS and not Zero Data Retention (ZDR).